Halfway through a long session, Fatima, an engineer at a veterinary clinic chain, wanted to give the agent one more tool. She sent an update containing just that tool and found that the earlier ones were gone.

That result follows from how the beta Claude Managed Agents API for Amazon Bedrock handles a mid-session agent configuration update, `BetaManagedAgentsBedrockSessionAgentUpdate`. Only `tools` and `mcp_servers` can be updated, and the update is a full replacement: the array provided becomes the new value. To preserve existing entries, Fatima must GET the session, modify the array, and POST it back:

```
GET  /anthropic/v1/sessions/{session_id}
POST /anthropic/v1/sessions/{session_id}
```

Between the two calls she appends her new tool to the existing `tools` array. The same steps apply when she adds an entry to `mcp_servers`.